A product manager for a live tutoring app hears that students dislike waiting for replies, and he is willing to pay more for quicker responses. Anthropic's pricing page describes fast mode, offered for Claude Opus 5.5 and Fable 5.2. According to Anthropic, it gives up to 2.5x faster speeds at 2x standard pricing.

The two numbers work differently. The price is stated as a fixed multiple, so usage that costs $300 at standard pricing costs $600 in fast mode. The speed is stated as "up to 2.5x," which is a maximum and not a promise for every request. He also confirms which model his app uses, because the page names only Opus 5.5 and Fable 5.2 for fast mode. He budgets for double the cost and treats 2.5x as the best case.